**Which Activity Feed event types do I need to follow a Claude Enterprise connector request from start to finish?**

Follow three:

- `admin_request_created`: a member asks for a connector in claude.ai, and `request_type` is `enable_connector`.
- `admin_connector_request_resolved`: an API key approves a request, or a key or an owner denies one.
- `mcp_server_created`: a key's approval adds the connector, or an owner adds it in claude.ai.

The third one matters more than its name suggests. An owner approves a request by adding the connector, which normally records only `mcp_server_created`. An audit limited to `admin_connector_request_resolved` can therefore miss those approvals. Reading the feed takes `read:compliance_activities` or `read:org_audit`. Key-driven decisions go through the Connectors API, which is in beta and unavailable to organizations with HIPAA readiness enabled.